A script that parses YAML from a list or stream command of the Anthropic CLI (`ant`) sees a different shape depending on the installed version. In `ant` 2.17.0 the `yaml` form of lists and streams changes to a single YAML list. To keep automation around the Claude API clear of that change, request these outputs with `--format jsonl`, as this command does for agents:

```sh
ant beta:agents list --transform '{id,name,model}' --format jsonl
```